`client.beta.agents.archive` (Python and TypeScript; `client.Beta.Agents.Archive` in Go) calls ArchiveAgent, `POST /v1/agents/{agent_id}/archive`, in the Claude Managed Agents beta. It has three effects on the agent, a saved configuration that sessions reference. The agent becomes read-only. Sessions that already exist continue. New sessions can no longer reference it. The step cannot be reversed, since the API offers no unarchive operation, which makes archived the terminal state of an agent. Agents also have no delete endpoint.